**Claude says "Unexpected error while invoking tool" on my MCP connector, but I can't find the `ofid_` ID everyone says to attach. Am I missing it?**

There isn't one to find. The `ofid_` reference ID accompanies connection and sign-in failures on claude.ai, and a failed tool call is neither: Claude's call reached your server, which returned an error result. When you report a tool-call failure on the `anthropics/claude-ai-mcp` GitHub issue tracker, include these instead:

- the name of the tool
- the time of the failure, in UTC
- the connector URL

Before filing, run the same call against your server in MCP Inspector and compare the result with Claude's error. Also check your logs for the tool handler's error and whether it affects every user or one account.